# Lab notebook: six deliberate edits to a replayed conversation

**Setup.** A short order-lookup conversation with Claude Haiku 5.5 on the Claude API, with `thinking` blocks replayed. The model has preserved thinking, so an edit to content already sent loses the reasoning after that point (`drop_block`) or fails the request (`error`). I changed one thing per trial and diffed the two requests with `prefix_diff.py`.

**Trial 1: clock in the system prompt.** Mismatch. The attribution line names the site, the first changed character and both versions:

```text
system[0] changed at char 53: "... Be concise." -> "... Be concise. Current time: 2026-09-02T15:04:05Z."
```

**Trial 2: reminder stripped from an earlier user turn.** Mismatch, located down to the content block:

```text
messages[2] (user) content[1] (text) removed: {"text":"<reminder>Answer in one sentenc...
```

**Trial 3: first exchange deleted.** Mismatch, given as an index range with roles:

```text
messages[1..2] removed (assistant, user)
```

**Trial 4: trailing newline trimmed from a text block.** Match. Leading and trailing whitespace is ignored, as are whitespace-only text blocks and the choice between string content and one text block.

**Trial 5: double space collapsed in mid-sentence.** Mismatch. Interior whitespace is compared.

**Trial 6: old tool result shortened.** Mismatch. Tool-result text counts, and the same holds for `tool_use.input` values and image bytes in turns already sent.

**Observation.** Trials 4 and 5 both look like tidying, yet only one passes. The working rule is that a difference counts unless it is among the ignored cases. A date rendered into a tool description belongs with trial 1 and is reported against the named tool.